Several developers working on plugins in version control with CI/CD, and wanting updates to reach members automatically, should fill their Claude Team or Enterprise organization marketplace through GitHub sync or the beta GitLab sync. A different set of situations points the other way: a non-engineering team built the plugin, it's a prototype or one-off tool, neither GitHub nor GitLab is accessible, or the plugin needs a test run before joining a synced repo. For those, the recommended approach is manual upload.